**My MCP App works, but it looks like a rectangle pasted into the chat. How do I make it feel native to Claude, ideally with dark mode too?**

Two choices get you both results. Leave your app's background transparent so the conversation shows through the sandboxed iframe, and style text and borders with the host's style variables. Those variables are CSS custom properties, such as `--color-text-*` and `--color-border-*`, that Claude passes to your widget at runtime.

An MCP App built this way looks like part of the conversation instead of an embedded box. It also follows the user's light or dark mode automatically, which means you aren't maintaining your own guess at Claude's two palettes.